The deal skill in the Turbooffice plugin for Claude covers the real estate deal itself in TurboOffice, along with its clients and its photos. With it, a user can archive a deal or take one out of the archive, move a deal between stages, including to under contract, and change the list price of a listing.